**`makeNWSRequest` in the TypeScript MCP weather server**

`makeNWSRequest<T>` is the helper that queries the National Weather Service (NWS) API in the TypeScript Model Context Protocol (MCP) weather server quickstart. It fetches a URL with a timeout signal, throws when `response.ok` is false, and otherwise returns the JSON body cast to `T`. On failure it logs to stderr, which is safe for STDIO servers, and returns `null`.

```typescript
const USER_AGENT = "weather-app/1.0";

async function makeNWSRequest<T>(url: string): Promise<T | null> {
  const headers = {
    "User-Agent": USER_AGENT,
    Accept: "application/geo+json",
  };

  try {
    const response = await fetch(url, {
      headers,
      signal: AbortSignal.timeout(30_000),
    });
    if (!response.ok) {
      throw new Error(`HTTP error! status: ${response.status}`);
    }
    return (await response.json()) as T;
  } catch (error) {
    console.error("Error making NWS request:", error);
    return null;
  }
}
```